A dog groomer who employs three assistants notices punches like 8:53 AM and 5:07 PM on the week's timesheet. He asks whether those times will be tidied to the nearest quarter hour when payroll is prepared.

That depends on whether his shop has a rounding rule. The payroll-prep skill in Anthropic's Small Business plugin gives Claude this instruction for normalizing hours: "Rounding follows the owner's stated policy; with no policy, do not round at all."

Two outcomes are possible. If the groomer states a rounding policy, Claude applies that policy to the hours. If he has none, 8:53 stays 8:53 and 5:07 stays 5:07, and the hours stay unrounded. The skill counts this among its rules for keeping the timesheet honest, alongside leaving a missing clock-out as unknown.